Alerts at a ferry operator go to two people: one manages stored secrets and the other decides what each credential may do. The developer of its Claude activity export wants each access failure sent to the right person automatically.

The Compliance API on Claude Platform separates these cases by HTTP status and `error.type`. A 401 Unauthorized means that a Compliance Access Key (`sk-ant-api01-...`) or Admin API key (`sk-ant-admin01-...`) did not authenticate. An invalid, deactivated or expired key returns the type `authentication_error`, which belongs with the secrets owner. A 403 Forbidden with a missing-scope message means that the key in `x-api-key` is valid but holds no scope (a named permission) that the endpoint accepts. Its type is `permission_error`.

Route on the status code and `error.type`. Those values are part of the API contract, while the message text might be reworded over time.